**Our older project runs on a Claude key that isn't attached to any person or service account. I was going to set up the new app the same way, since that seems simplest. Good idea?**

Choose differently for the new app. A Developer API key created in the Claude Console with **Linked account** set to **Not linked** is a legacy workspace key, and that type shouldn't be used for new integrations with the Claude API. **Linked account** defines who the key acts as, and it has two other options. Your own name, marked **(you)**, gives a personal key. A service account gives a service account key, though only an organization admin can select one.